**My service account has a workspace membership I never created, marked `implicit: true`. How do I delete it?**

You can't, as implicit memberships cannot be removed. In the Claude API, every service account has an implicit membership in the default workspace when no explicit membership exists. The `ServiceAccountWorkspaceMember` object, which describes a service account's membership in a workspace, flags this case through `implicit`, a boolean-or-null field that is true for that default-workspace membership. An implicit membership has the role `workspace_user`. To add the account to a workspace with a role of your choosing, call `POST /v1/organizations/service_accounts/{service_account_id}/workspaces` with `workspace_id` and `workspace_role`, using an OAuth access token with the `org:admin` scope.